Lucas manages rental properties and wants an agent to begin every inspection review with three things in hand: a written request, a photo of the unit, and the lease. He asks whether a single opening message can carry all of them.

In the Anthropic Terraform provider's `anthropic_beta_deployment` resource, `initial_events` lists the events each session gets immediately after creation. A `user_message` event there has a `content` list of content blocks, and a block offers three optional attributes: `document`, `image` and `text`. Lucas gives each item its own block:

```terraform
user_message = {
  content = [
    { text = { text = "Compare the photo with the lease terms." } },
    { image = { source = { url = { url = "https://example.com/unit.jpg" } } } },
    { document = { source = { url = { url = "https://example.com/lease.pdf" } } } },
  ]
}
```